**After Terraform creates my vault credential, which values can I read from it? I'd like its ID and a way to tell whether it's been archived.**

Both are available. The `anthropic_beta_vault_credential` resource in the Anthropic Terraform provider exposes four read-only string attributes. `id` is the credential's unique ID and has the form `vcrd_...`. `created_at` and `updated_at` are timestamps in RFC 3339 format. `archived_at` tells you when the credential was archived, and it is null if the credential is not archived, so a null check answers your second question.